**All I've got is a `sesn_local_...` ID. What's the matching sandbox called in Kubernetes?**

For self-hosted Claude Managed Agents, query the `cma` namespace with the label `anthropic.com/session-id`. The resource type and the JSONPath depend on the cluster.

On GKE, list `sandboxes` and read the object's name:

```bash
kubectl -n cma get sandboxes \
  -l anthropic.com/session-id=sesn_local_011CZkZAtmR3yMPDzynEDxu7 \
  -o jsonpath='{.items[*].metadata.name}'
```

On other Kubernetes, list `sandboxclaims` and read the sandbox name from the status:

```bash
kubectl -n cma get sandboxclaims \
  -l anthropic.com/session-id=sesn_local_011CZkZAtmR3yMPDzynEDxu7 \
  -o jsonpath='{.items[*].status.sandbox.name}'
```

Substitute your own session ID. If the output is empty, check the ID and the namespace. It's also empty once the dispatcher, which starts sandboxes on Kubernetes, has deleted the sandbox, which happens minutes after a session ends.